**Is the accumulator helper mandatory?**

*Tiny Python script, one Claude Managed Agents thread stream, console output only. Can I skip the SDK helper?*

Yes. With the thread stream opened using `event_deltas=["agent.message"]`, a minimal loop prints each text fragment as it arrives and then prints the finished message:

```python
for event in stream:
    match event.type:
        case "event_delta":
            print(event.delta.content.text, end="")
        case "agent.message":
            print()
            for block in event.content:
                if block.type == "text":
                    print(block.text, end="")
            print()
        case "session.thread_status_idle":
            break
```

Keep the `agent.message` branch. In Claude Managed Agents (beta), that buffered event is the authoritative record. Previews are best effort: under load the server might shed deltas, leaving you with only a prefix of the text, while the buffered message still arrives complete.